During a product-launch webinar embedded on a bicycle maker's website, the marketing lead plans to ask viewers which frame color they prefer. Her developer, Aiko, has to make the question appear on screen the moment the vote opens and know when it closes.

The Zoom Meeting Web SDK signals webinar polls through two events, both handled with `client.on(...)`. The `poll-started` event fires when a poll begins, and its payload carries the poll itself in `payload.poll`. The `poll-ended` event fires when the poll finishes. The Zoom plugin's Meeting SDK webinars reference in anthropics/knowledge-work-plugins shows both handlers:

```javascript
client.on('poll-started', (payload) => {
  console.log('Poll started:', payload.poll);
  displayPoll(payload.poll);
});

client.on('poll-ended', (payload) => {
  console.log('Poll ended');
});
```

Aiko hands `payload.poll` to her display code when the first event arrives and uses the second as her cue that voting is over.